Two problems can affect a campaign brief drafted in Claude Cowork: a generic outline that reviewers must remap to their own template, and kickoff slides that say something different from the brief. Stating the wanted parts at the start of the prompt (objective, audience, message, channels, timeline, metrics) prevents the first. Requesting the deck together with the brief prevents the second. Claude Academy labels these techniques "Name the sections" and "Ask for both deliverables at once."